# Test plan: validating adaptive thinking on Claude Opus 4.6 before cutover

**Scope.** A Claude API integration on Claude Opus 4.6 is leaving extended thinking (`thinking.type` of `"enabled"` with a `budget_tokens` allowance) for adaptive thinking (`thinking.type` of `"adaptive"`, with depth set by `output_config.effort`). The plan runs before production traffic moves.

**1. Assemble the sample.** Draw it from real requests, and keep the results they produced under extended thinking as the baseline.

**2. Pick candidate effort levels.** Begin with the level recommended for Claude Opus 4.6. The size of the old budget plays no part in the choice, since budgets should not be mapped to levels. Run additional levels against the team's own evaluations and let those results decide.

**3. Record these measures for each run.**

| Measure | Compared with |
| --- | --- |
| Answer quality | Baseline answers |
| Latency | Baseline timings |
| `usage.output_tokens_details.thinking_tokens` | Baseline thinking token counts |

**4. Account for the cold cache.** Thinking settings form part of the cached prompt, so the first request sent with the new settings misses the prompt cache. Mark that request in the results, because the miss is an expected effect of the switch.

**5. Look for cut-off responses.** Filter the runs for a `stop_reason` of `max_tokens`. Thinking and the visible answer both have to fit inside `max_tokens`. Where responses end this way, either increase the limit or step the effort level down, then rerun the sample.

**Fallback.** On Claude Opus 4.6 the budget can be restored between turns, at the price of another cache miss on the next request. Claude 4.7 and later models offer no such rollback, because they reject `"enabled"`.